Getting a Claude Tag Bundle onto a Slack channel or workspace with Terraform starts outside Terraform, because the provider has no resource for creating Bundles. You can make one in claude.ai. Terraform can then read it with the `anthropic_beta_claude_tag_bundle` data source, or list all of the organization's Bundles with `anthropic_beta_claude_tag_bundles`. Existing attachments, called Bundle targets, are readable singly through the `anthropic_beta_claude_tag_bundle_target` data source or per Bundle through `anthropic_beta_claude_tag_bundle_targets`. The attaching is done by the `anthropic_beta_claude_tag_bundle_target` resource. The Claude Tag API is in beta and restricted to Claude Enterprise organizations.